**Q: With a long forwarded email chain, surely the newest message is the one that defines the job? That's how I'd expect Claude for Manufacturing to read it.**

The plugin's customer-inquiry-intake skill says otherwise. For a request for quotation (RFQ) that arrives as a forwarded thread, it describes the case where the requirement sits in the fourth message down, and it gives Claude three instructions. Claude is to read the thread, and to cite the message that each extracted field came from. The third instruction addresses your assumption directly: "Do not treat the latest message as the requirement just because it is latest." Being the most recent message is not enough to make it the requirement.